During code review at a parking-payments company, a reviewer flags a Java helper that swaps the GitHub token on a running agent job. The author passed the session's ID as the first argument, and the reviewer suspects that the two identifiers are in the wrong places.

The reviewer is right. In Claude Managed Agents, a mounted repository is a resource belonging to a session, so the update names both. With the Java SDK's beta call `client.beta().sessions().resources().update(...)`, the first argument is the repository resource ID. The session ID goes inside the params through `.sessionId(...)`.

```java
import com.anthropic.models.beta.sessions.resources.ResourceUpdateParams;

client.beta().sessions().resources().update(repoResourceId, ResourceUpdateParams.builder()
    .sessionId(session.id())
    .authorizationToken("ghp_your_new_github_token")
    .build());
```

`ResourceUpdateParams` is imported from `com.anthropic.models.beta.sessions.resources`, one package level below `com.anthropic.models.beta.sessions`. The value of `repoResourceId` comes from `client.beta().sessions().resources().list(session.id())`, by reading `.asGitHubRepository().id()` on the repository's entry.